**"Test Auto mode checks on one device"**

"Test Auto mode checks on one device" is the procedure that shows whether the model provider reviews Claude's actions in Auto mode. For Claude Desktop on 3P with the Claude API (`inferenceProvider` set to `anthropic`), an administrator begins at the step **Start a Code session in Auto mode** and repeats the procedure for each model that users can select. A pass requires a diagnostic report that shows a `verdict` line and shows no `no_verdict` line.